**How a wrong email or failed payment hides a Claude plan**

When a payment method fails, a Claude Pro, Max, or Ultra account bought on the web can be downgraded. Settings > Billing shows the recent payment status and lets the subscriber fix the payment method or billing details. Signing in with an email other than the one used for the paid account has a similar visible result, and the remedy is to try the other addresses that might have been used. These are the two things to check when a paid plan appears as a free account.